Hana, a technical writer, asks Claude Code to add two-line docstrings across a module. She is in manual mode, where Claude asks before changing a file or running most commands. The first proposal appears, and she is unsure which answer to give.

Each proposed change comes with a diff, showing what would be altered, and three choices:

- **Yes** applies this one change only.
- **Yes, and don't ask again for edits** auto-approves file edits for the rest of the session.
- **No** rejects the change and lets her explain why.

Hana picks "No" on the first docstring and explains that it runs too long. She accepts the corrected version with "Yes." After several good ones, she chooses "Yes, and don't ask again for edits," knowing that this approval covers file edits and lasts for the remainder of that session.